Making Agent Skills available to Claude on a Messages API request is done through the request's container setting. With the Anthropic Go SDK, build a `[]anthropic.SkillParams` slice, put it in `ContainerParams.Skills`, and pass a pointer to that struct as `OfContainers`. No beta namespace is involved, though skills do depend on a code execution tool.

```go
params := anthropic.MessageNewParams{
    Model:     "claude-opus-5-6",
    MaxTokens: 16000,
    Container: anthropic.MessageCreateParamsContainerUnion{
        OfContainers: &anthropic.ContainerParams{Skills: skills},
    },
    Tools: []anthropic.ToolUnionParam{
        {OfCodeExecutionTool20260521: &anthropic.CodeExecutionTool20260521Param{}},
    },
    Messages: []anthropic.MessageParam{
        anthropic.NewUserMessage(anthropic.NewTextBlock("Create a 3-slide presentation on X")),
    },
}
```